**The visual-token formula for Claude API images**

The visual-token cost of an image in the Claude API is `ceil(width / 28) * ceil(height / 28)`. Each dimension is divided by 28 and rounded up, and the two results are multiplied. An 800x600 image gives 29 × 22 = 638 visual tokens. The per-image maximum is 4784 on Claude 4.7 and later models and 1568 on all other models. In Python:

```python
import math

width, height = 800, 600
visual_tokens = math.ceil(width / 28) * math.ceil(height / 28)  # 638
```